An architecture studio has an agent that reviews building drawings, a job that can last a long time. To find out when something important happens, an intern wrote a loop that asks the API for the job's state again and again, mostly getting the same answer.

Claude Managed Agents replaces that loop with webhooks, which are in beta on the Claude API and Claude Platform on AWS under the beta header `managed-agents-2026-04-01`. A session, the agent's long-running interaction, announces its major state changes to an endpoint that the studio registers on the Webhooks page of the Claude Console. The URL must be HTTPS on port 443 with a publicly resolvable hostname, and it receives only the event types it subscribes to.

Webhooks do not replace the SSE event stream. Most real-time interaction with a session still travels over that stream, and the webhooks cover the major changes.